`default_inference_geo` is a workspace setting on Claude Platform on AWS that supplies the inference geography for any request that leaves out the `inference_geo` parameter. When a workspace has no such default configured, those requests use `global`, under which inference can route to any Anthropic-operated data center worldwide. The platform also offers a second workspace-level inference geography control, `allowed_inference_geos`.